`providers/cais/cited-pages.md`, titled "Showing a page CAISey cited", is a rules file in Claude for Financial Advisors, Anthropic's plugin of advisor workflows for Claude Cowork. It applies when an advisor asks to see the source of something that a document cites to CAIS, one of the providers the plugin covers. An ordinary read of CAIS never displays the cited page. Such a read only carries each citation and the session link into what it returns, and the finished document holds both.